`message.content` in the Anthropic Python SDK holds the content of a Claude API response as a list of blocks, where `message` is the object that `client.messages.create` returns. Every block carries a `type`. Blocks whose type equals `"text"` expose Claude's words through `block.text`, so a program loops over the list, tests the type, and prints the matches.

```python
import anthropic

client = anthropic.Anthropic()
message = client.messages.create(
    model="claude-opus-5-6",
    max_tokens=1000,
    messages=[{"role": "user", "content": "Name three renewable energy sources."}],
)

for block in message.content:
    if block.type == "text":
        print(block.text)
```